One broken chart should not stop the remaining charts of an earnings preview from rendering. For that reason Claude isolates every chart call: one `<script>` element per call, a try-catch around it, and the failure written out through `console.error` with the figure's number.

```html
<script>
try {
  createMarginChart('chart-margins', [...], [...], [...]);
} catch(e) { console.error('Figure 2 error:', e); }
</script>
```

This pattern is mandatory in Phase 7 of `earnings-preview-single`, the single-company earnings preview skill in S&P Global's partner-built plugin.